# Describing Success and Failure in SKILL.md

The instructions of a skill for Claude, kept in its SKILL.md file, can say what a good outcome looks like and what to do after a bad one. Anthropic's "The Complete Guide to Building Skills for Claude" makes room for both in its recommended template and its best practices.

Success is described step by step. The template breaks its Instructions section into numbered steps with headings such as `### Step 1: [First Major Step]`. The sample step contains a clear explanation of what happens, then an example command in a bash code block (`python scripts/fetch_data.py --project-id PROJECT_ID`), then a line reading `Expected output: [describe what success looks like]`.

Failure has a section of its own, Troubleshooting, where every entry takes the same shape:

```markdown
### Error: [Common error message]
Cause: [Why it happens]
Solution: [How to fix]
```

"Include error handling" is also one of the guide's best practices for instructions, and the illustration concerns MCP servers, which give tool access to a service. Under a "Common Issues" heading, an entry titled "MCP Connection Failed" addresses the message "Connection refused" with three numbered steps. The first is to verify that the MCP server is running by checking Settings > Extensions. Confirming that the API key is valid comes second. The third is to try reconnecting through Settings > Extensions > [Your Service] > Reconnect, where the bracketed part stands for the service in question.

The template's Troubleshooting entry and the "Common Issues" sample both identify a problem by its error message. They differ in layout, since the template pairs a cause with a solution and the MCP sample gives an ordered list of steps.